A Java team is building a maintenance assistant for factory technicians. They want it to keep notes on each machine between shifts, and they want to decide for themselves where the notes are kept. They assume they must write all of the plumbing from scratch.

The Claude API memory tool suits this design. It gives Claude files that persist between sessions, and it is a client-side tool, which means the team's own implementation controls storage. Claude issues memory commands, and the team's handler carries them out on the storage it manages.

Some of the work is already done. The Python, TypeScript, Java and C# SDKs provide helper classes or functions for implementing the memory backend, so the team can build on the Java SDK's helpers and supply its own storage logic.